**Two secrets that the MCP tunnel proxy must never read**

In a Claude Enterprise MCP tunnel run with Docker Compose, the key of the certificate authority (CA) and the connect token are off limits to the proxy. The reference Compose file enforces this by handing the container only its config, certificate and key:

```yaml
    volumes:
      - {type: bind, source: ./config/mcp-proxy.yaml, target: /etc/mcp-gateway/config.yaml, read_only: true, bind: {create_host_path: false}}
      - {type: bind, source: ./data/tls.crt, target: /data/tls.crt, read_only: true, bind: {create_host_path: false}}
      - {type: bind, source: ./data/tls.key, target: /data/tls.key, read_only: true, bind: {create_host_path: false}}
```

These entries belong to the `mcp-proxy` service.